**`cleanupPeriodDays` and the Postgres session store**

`cleanupPeriodDays` is the CLI setting that sweeps local-disk transcripts under `CLAUDE_CONFIG_DIR`. That sweep is independent of the database rows kept by `PostgresSessionStore`, the Postgres reference `SessionStore` adapter in the Claude Agent SDK for Python. The setting therefore does not expire rows in the `claude_session_store` table. Those need their own retention measure, such as a scheduled `DELETE` on the `mtime` column or partitioning the table by `mtime`.